**Secrets inventory for a company with four Claude deployments**

An operations team lists what each automation job authenticates with. An Admin API key (`sk-ant-admin...`) is the usual credential for the endpoints under `/v1/organizations/*`, yet none of these four jobs uses one.

| Job | Where it runs | Credential |
| --- | --- | --- |
| Register end customers | Claude API | Developer API key or `workspace:developer` token |
| Create workspaces | Claude Platform on AWS | The user's AWS credentials |
| Export usage | Claude Models on Google Cloud (Anthropic managed) | Google Cloud credentials |
| Sync groups | Claude Enterprise (claude.ai) | Scoped claude.ai key |

The registration job calls `/v1/user_profiles`, an API that stands apart from the Admin API. Whoever owns its credential, a person or a service account, must hold the developer role or a higher one.

The AWS job signs its requests and sends them through Amazon's gateway. Admin API keys don't work there, and OAuth tokens don't either.

Admin API keys are equally unusable on Google Cloud. The export job calls the organization-level base URL, and among the predefined roles only `roles/claude.admin` grants the permissions for the usage and cost analytics endpoints (beta) and the legacy usage report.

For the Enterprise job, the primary owner creates the key in claude.ai with the scopes that match the calls. This one kind of key serves members, invites, and usage and cost analytics. It also serves the Enterprise-only endpoints: groups and group members (read and write), custom-role reads, spend limits and the Claude Enterprise Analytics API. Current SDK releases expose them under `client.beta.organization`.